A new Inference hooks configuration in a Claude Enterprise organization is set to inspect both prompts and tool calls. Each prompt goes to the AI security server because **Check prompts and tool calls** starts on. The tool calls in Claude's responses are sent too, and held for a verdict before running, because **Validate tool calls** also starts on. If that second switch shows as off and won't change, prompt checking has been turned off. It also does nothing until **Enforce verdicts** is on.